The Zoom plugin's guide "Backend Automation with Server-to-Server OAuth" is written for someone building a backend service that works with no user interaction and needs account-wide access to the Zoom API. The tasks in its scenario are automatically creating and managing meetings for an organization, generating meeting reports, and provisioning and deprovisioning users. The Zoom plugin is a partner-built Claude plugin in anthropics/knowledge-work-plugins.